**Q: I'm new to product management and running my first sprint next week. What should I have ready before I use /sprint-planning from Anthropic's product-management plugin?**

Expect the skill, which comes from the anthropics/knowledge-work-plugins repository, to ask for five inputs. First is the team: who is on it and how available each person is this sprint. Second is the sprint length, in days or weeks. Third is the prioritized backlog, which can be pulled from a tracker, pasted in or simply described. Fourth is carryover, meaning anything unfinished from the last sprint. Fifth is dependencies, meaning anything blocked on other teams. The skill lists these under the heading "What I Need From You".